Order by Cash App, a plugin in the Claude marketplace, covers four steps of getting food from a local restaurant. A user can discover nearby restaurants, compare menus, customize the order and check out. According to the plugin's listing, all four of these steps take place in the Claude conversation, from the first search for a restaurant to checkout.